**`mcp_servers` and `tools` in the Archive Agent example**

`mcp_servers` and `tools` are arrays in the example Managed Agents agent that the Claude API's beta Archive Agent endpoint returns. The MCP server entry has `name`, `type` (`url`) and `url`. The tools entry has the type `agent_toolset_20260401`, a `configs` array and a `default_config`.

```json
{
  "mcp_servers": [
    {
      "name": "example-mcp",
      "type": "url",
      "url": "https://example-server.modelcontextprotocol.io/sse"
    }
  ],
  "tools": [
    {
      "configs": [],
      "default_config": {
        "enabled": true,
        "permission_policy": { "type": "always_ask" }
      },
      "type": "agent_toolset_20260401"
    }
  ]
}
```